Timing explains why signed requests fail when the signing secret comes from a Claude Managed Agents vault. The client builds its signature inside the sandbox, where the environment variable contains only a stand-in string. The true value is substituted later, at egress, and by then the signature has already been calculated from the wrong input, so the receiving service refuses it. Signing schemes that derive a signature from the secret, AWS SigV4 among them, therefore do not work with credentials of type `environment_variable`.